`client.Messages.New` sends a message request to the Claude API in the Anthropic Go SDK. Its first argument is a context and its second is an `anthropic.MessageNewParams` struct. Two values come back: the message and an error.

```go
message, err := client.Messages.New(context.TODO(), anthropic.MessageNewParams{
	MaxTokens: 1024,
	Messages: []anthropic.MessageParam{
		anthropic.NewUserMessage(anthropic.NewTextBlock("What is a quaternion?")),
	},
	Model: anthropic.ModelClaudeOpus5_6,
})
if err != nil {
	panic(err.Error())
}
```